**Letter to a colleague: can our portal file spend limit requests for people?**

You asked whether the internal portal could submit a "please raise my limit" request on behalf of a Claude Enterprise member. It can't, at least not through the Spend Limits API, which has no endpoint for creating these requests. A spend limit increase request comes into being when the member clicks **Request more usage** in claude.ai. It starts with status `pending` and waits for an admin. The API lets us list requests, read one, and approve or deny it.

The portal's help text should also explain why a second click gets nowhere. Each member can have only one `pending` request, so an open request blocks a new one until it is resolved. The other two statuses, `approved` and `denied`, are terminal: a request that reaches either one stays there.

If the real goal is to give someone more room without waiting for a click, the portal can set a per-user override with `POST /v1/organizations/spend_limits`. An override pins the member to a specific spend limit, whatever they would otherwise inherit. One catch applies when that member already has a pending request: the direct call changes the limit and leaves the request where it was. To close it, call `POST /v1/organizations/spend_limit_increase_requests/{id}/approve`, which writes the identical per-user spend limit row and resolves the request as well.

Both calls need an Enterprise Admin API key with the `write:spend_limits` scope. The API serves Claude Enterprise organizations only, so our Claude Console organization can't use it.